The digest skill in the Enterprise Search plugin (Anthropic's repository anthropics/knowledge-work-plugins) builds daily or weekly summaries of activity across connected tools such as chat, email and cloud storage. It tells Claude to group a digest by topic or project, not by source. The skill gives its reason in these words: "users care about what happened, not where it happened". In its example, one heading, "Project Aurora", gathers a chat thread, an email, a document update and project tracker changes.